**Q: My understanding is that outside of coding, data analysis is where agents have paid off most. Is that right?**

Yes, according to the 2026 State of AI Agents Report published on claude.com. When respondents were asked which agentic tasks (tasks carried out by AI agents) had been most impactful for their organization, data analysis and report generation ranked first beyond coding, named by 60%. Enterprises were the most enthusiastic group, at 65%. Second place went to internal process automation, chosen by 48% overall and 52% of enterprises. The report links the enterprise figure for data analysis to larger organizations typically having more data, more complex reporting requirements and more people spending time on analysis.